A tutoring solver built on Claude Managed Agents (beta) takes one problem, works it out and replies, with nothing to fan out. Like any simple or single-step agent, it needs no roster (listed delegate agents) and no dynamic workflows (background runs of many agents in phases). The picture changes for a document Q&A agent that splits one question's reading among copies of itself: give it a roster and write `workflows: {"type": "disabled"}`. A team of helpers or specialists that the user requested is different again, and keeps dynamic workflows on.